Anthropic-provided tools are built to be used side by side, listed in a single `tools` array of a Claude API request. The usual pairing covers complementary stages of a workflow: one tool gathers or discovers material, and a second one processes it or acts on it. Web search with code execution follows this shape, as does web search with web fetch. These common pairings on Claude Platform are offered as starting points and are not prescriptions, so a developer can mix them in whatever way the task calls for.